**Quick one: `/status` now shows "Cloud sessions". Is that what used to be called Claude Code on the web in messages?**

Yes. Claude Code 2.1.274 changed the wording in several places. The GitHub line in `/status` now reads "Cloud sessions". Messages from the `/web-setup` and `/ultrareview` commands, and teleport messages, now say "cloud session" where they previously said "Claude Code on the web". If you have notes or onboarding guides that quote the older text from those messages, they won't match what version 2.1.274 prints, so update them to the "cloud session" phrasing.